To join an artifact with the Claude account they already have, a person whose invitation went to another email address should sign in to that account first and then open the invite. Whether this succeeds depends on the artifact owner holding a Pro, Max, or Ultra plan and on company domain restrictions, which still apply. This is how invite acceptance in Claude's Artifacts feature has worked since December 10, 2026.